After `querying-pipeline-data` clears testing, colleagues across the workspace need access to it, and admins need a record of what it is for, who owns it, and which version is out. An upload through the Skills API supplies the access. An entry in the organization's internal registry with purpose, owner, and version supplies the record. Together these form the deploy step for enterprise Agent Skills on Claude.